**PyPI, NuGet, OCI and MCPB packages in the MCP Registry**

PyPI, NuGet, OCI and MCPB are non-npm package types that a Model Context Protocol (MCP) server can use when it is published to the MCP Registry (currently in preview). The overall publishing flow for them is identical to the flow for an npm package. One step differs: ownership verification, whose mechanism depends on the package type. After completing the verification that applies, the publisher follows the remaining steps unchanged.